# How to get `.env` into Claude Code worktrees

A git worktree that Claude Code creates is a fresh checkout. Untracked files such as `.env` are therefore absent from it by default. A `.worktreeinclude` file in the project solves this by naming the gitignored files to copy from the main repository into every new worktree.

1. Confirm that the file is gitignored. Claude Code copies a file only when two conditions are both met: the file matches a pattern in `.worktreeinclude`, and it is also gitignored.
2. Create `.worktreeinclude` and write its patterns in `.gitignore` syntax:

```text
.env
```

3. Have Claude create a worktree. Claude Code reads the list in three cases: the `--worktree` flag, the `EnterWorktree` tool, and a subagent that uses `isolation: worktree`.

The third case matters for projects that define subagents. A subagent is defined by a Markdown file in `.claude/agents/` that has `name` and `description` frontmatter. It has its own system prompt, its own tool access and, optionally, its own model, and it runs in a separate context window when you or Claude invoke it. That makes subagents useful for parallel work and isolated tasks. When one of them works in a worktree through `isolation: worktree`, the same `.worktreeinclude` patterns decide which gitignored files it finds there.

If `.env` is still missing from a new worktree, check the pattern and the file's ignore status, since failing either test prevents the copy.